**What schedule info does `anthropic_beta_deployments` return?**

Each deployment's `items.schedule` has a `cron` variant, and the Anthropic Terraform provider exposes four read-only attributes on it: `expression`, `timezone`, `last_run_at` and `upcoming_runs_at`. The `expression` is the 5-field POSIX cron expression. The `timezone` is an IANA timezone identifier, for example "America/Los_Angeles" or "UTC". The other two are computed timestamps: `last_run_at` records when the most recent scheduled run started, and `upcoming_runs_at` lists upcoming cron occurrences. A schedule's presence enables scheduled execution, and a null `schedule` means that the deployment is manual-only.